**Design note: a storage layer for Claude's memory tool**

**Context.** Our agent calls the Claude API with the memory tool, which lets Claude keep notes outside the conversation. The tool neither saves nor reads anything by itself. Claude sends one of six commands, and our code performs the action and reports the result back. The storage layer is therefore ours to build.

**Where notes live.** Claude refers to a note by a path such as `/memories/rules.md`. Since that path is only a label, we are free to map it to a folder on disk or to a database. We chose a folder on disk, and we call it the memory folder below.

**Operations to support.** Besides `create`, which saves a note, the layer implements five commands. A `view` returns the list of files when given a folder and the text when given a file. Two commands edit a file: `str_replace` swaps some text for other text, and `insert` adds text at a given line. The last two apply to files and folders alike: `delete` removes one, and `rename` renames or moves one.

**Validation.** Our code acts on whatever path Claude sends, so one validator runs before every operation. It refuses a command in four cases:

1. The path does not begin with `/memories`.
2. The path includes `..` or a backslash, either of which can lead out of the folder.
3. The file's real location falls outside the memory folder. A symbolic link inside the folder can point anywhere, so we test where the path really ends up.
4. The command would delete or rename the memory folder itself, which would take every note with it.